Two teammates at a pet food subscription service disagree about a log message mentioning a failed secure handshake. One wants to reissue certificates today, and the other thinks it's noise.

Counting the lines settles it. Their order tool is a Model Context Protocol (MCP) server that Claude reaches through an MCP tunnel in Claude Enterprise, and the message, `tls handshake failed`, comes from the tunnel's proxy. One such line during a reconnect is expected and calls for no fix.

If the line appears again for each request, Anthropic is rejecting the proxy's certificate. The team then checks whether the certificate authority (CA) is active on the tunnel, whether the route name contains an underscore, whether the server certificate expired, and whether a certificate they supplied misses a requirement. For research preview tunnels, this reading applies on release 3.0.0 or later.